**Why spreadsheets are difficult for AI agents: the case of Shortcut**

Anthropic's case study of Shortcut, the AI spreadsheet tool from Fundamental Research Labs, describes spreadsheet tasks as deceptively complex for AI agents. One financial model can hold hundreds of thousands of related cells spread over multiple sheets, and it lacks the scaffolding that coding agents are typically given. The work includes extracting data from documents, creating formulas across interconnected cells, detecting errors, and auditing models. An agent asked to finish or audit a model has to be accurate, and it also has to understand how the sheets relate to each other.

Human teams spend a long time on such models too. Nico Christie, the lab's co-founder and the leader of Shortcut, previously worked in financial consulting, where a team could spend weeks iterating on a single model before the client signed off. In Christie's view, "AI is coming for spreadsheets now the same way it did for coding."

To measure AI performance, the lab built a benchmarking infrastructure of realistic, difficult Excel problems, each with a verifiably correct answer. The best models tested when Shortcut first launched scored in the 4-to-5.5 range out of 10. Christie reported that with other model providers, tasks failed roughly 70% of the time.

Shortcut divides multi-sheet work among several instances of Claude, called sub-agents. Asked to audit a complex workbook, it spins off sub-agents that explore each sheet in parallel and feed their findings back to a main agent, a pattern similar to how Claude Code operates. The architecture can run 10+ sub-agents simultaneously. A ten-sheet financial model might involve six to ten of them, each checking a different tab for errors, structural issues, and missing data.